Student onboarding at the start of a clinic semester, with practice exercises, is the job of `/legal-clinic:ramp` in the legal-clinic plugin of Anthropic's Claude for Legal. When the semester ends and cases must be passed on, the handoff memos come from `/legal-clinic:semester-handoff`. If a clinic runs under formal supervision, the professor also has a review queue, opened with `/legal-clinic:supervisor-review-queue`.